**Event listeners across the life of a Zoom Meeting SDK Windows app**

An event listener, or handler, is code that an app registers so that it runs when the SDK reports a change. The Meeting SDK Windows preflight runbook in the partner-built Zoom plugin for Claude addresses listeners at setup, during the meeting, at teardown and in troubleshooting.

Registration belongs to the first lifecycle step, together with initializing the SDK. Authentication of the SDK session or token comes second, and joining or starting comes third.

During a meeting, the runbook sets three expectations. Changes in meeting or session state should be correlated with participant identity and role. Two kinds of transition, reconnecting and the waiting room, should be handled explicitly. Callback, promise and event handlers should stay idempotent, which means that a repeated call adds no further effect; the stated reason is to avoid duplicate actions.

At the end, the app should leave the meeting and release SDK resources cleanly. Listeners and subscriptions should be removed when the component or the app is torn down. The same cleanup and upgrade check carries a release reminder, which is to re-check Zoom's quarterly version enforcement windows before shipping updates.

Mistakes in listener management have a recognizable symptom. The runbook's fast decision tree traces random event behavior to listeners that were attached more than once or detached too early. A developer who sees erratic events therefore has two places to review in the code: the point where handlers are attached and the point where they are removed.